`mcp-tunnel` is the name that Helm commands use, along with `values.yaml`, when you remove one install of a Claude Enterprise MCP tunnel. An install that has another install name puts that name wherever `mcp-tunnel` appears in its steps and commands. Docker Compose commands run in the install's deployment directory. Argo CD and `kubectl apply`, Kustomize included, take the Helm instructions wherever the tool has none of its own. These rules hold unless a particular step says otherwise.